**The four headings of the sample project-level CLAUDE.md**

The example CLAUDE.md in the appendix of Anthropic's guide "Scaling agentic coding across your organization" describes a sample project, Project Feline, a cloud task scheduler. CLAUDE.md here is a Markdown file of project notes and rules. Beneath the title, its content is divided among four second-level headings, each followed by a short bulleted list:

```markdown
# Project Feline - Cloud Task Scheduler

## Development Environment
## Claude Code Guidelines
## Architecture Notes
## Current Sprint Focus
```